**What `builtin` does and doesn't replace in Claude Desktop**

`builtin` is the value of the `sshTransport` setting (Claude Desktop 1.52386.0 or later) that has the app's built-in SSH client make the connection for SSH remote sessions. It doesn't remove the device's OpenSSH tools from the picture. Claude Desktop still runs them for three jobs: evaluating the user's SSH configuration, looking up host keys, and running the session's terminal.